The Azure Marketplace is where charges for Claude in Microsoft Foundry are billed. Usage of Claude models deployed in a Foundry resource is measured in Claude Consumption Units, and this holds for both deployment types, Global Standard and US Data Zone Standard. The customer handles cost management from the Azure subscription. Rate details are published on the Claude in Microsoft Foundry pricing page.